**Four mistaken beliefs about Claude's code execution tool, corrected**

The code execution tool gives Claude a server-side sandbox container in which to run code. The beliefs below tend to come up when an application still uses the legacy version, `code_execution_20250522`.

**"The legacy tool can already run shell commands."** It cannot. Python was its only capability. Bash commands and file operations arrive with `code_execution_20250825` and later versions.

**"Upgrading means rewriting the request."** The upgrade step is a change to the tool type, from `"type": "code_execution_20250522"` to `"type": "code_execution_20250825"`. The resulting tool definition is:

```json
{"type": "code_execution_20250825", "name": "code_execution"}
```

If the application parses responses programmatically, a review of that handling goes with the change.

**"The response will look the same afterward."** The legacy tool answered with `code_execution_result` blocks, and the API no longer sends those once you upgrade. Bash commands come back as `bash_code_execution_result`, and file operations come back under types matching `text_editor_code_execution_*_result`. Any code that selects results by the old type name has to account for the new ones.

**"The retention period applies only to what Claude's code produced."** Container data is retained for up to 30 days, and that retention applies to all data processed within the container environment. Files that you uploaded count, as do execution artifacts and outputs. Files that code execution creates in the Files API follow a separate rule and remain until you delete them.